**SDK additions in Claude Code 1.0.86 through 2.0.5**

The Claude Code SDK grew over several releases. Version 1.0.86 added UUIDs for all SDK messages and the `--replay-user-messages` flag, which replays user messages back to stdout. Version 1.0.94 added custom tools as callbacks. Version 1.0.109 brought partial message streaming through the `--include-partial-messages` CLI flag. Later, version 2.0.5 added `SDKUserMessageReplay.isReplay` to prevent duplicate messages.

```
--replay-user-messages
--include-partial-messages
```